After a client asks for completion options with `completion/complete` and the server handles the request successfully, the reply under the Model Context Protocol (MCP), version 2026-07-28, must include `jsonrpc: "2.0"`, an `id` typed `RequestId`, and a `CompleteResult` placed in `result`. None of the three is optional. The schema calls this success message `CompleteResultResponse`.

```json
{
  "jsonrpc": "2.0",
  "id": "completion-example",
  "result": {
    "resultType": "complete",
    "completion": { "values": ["flask"], "total": 1, "hasMore": false }
  }
}
```